**I already know the normal Claude Code privacy switches from using it on my laptop. Do I need a different set for the self-hosted runner, or will the same ones work?**

The same ones work. In a Claude Code self-hosted environment (public beta on Team and Enterprise plans), these general Claude Code telemetry controls apply to the session child processes that the runner launches:

- `DISABLE_TELEMETRY`
- `DO_NOT_TRACK`
- `DISABLE_ERROR_REPORTING`
- `CLAUDE_CODE_DISABLE_NONESSENTIAL_TRAFFIC`

Set them on the runner process, the program that executes sessions on your hosts. The runner re-asserts them after it applies any environment variables provided by the server, so the values you chose take precedence over the server's.